`chat_cowork_unified_metrics.chat.distinct_conversation_skill_used_count` and `chat_cowork_unified_metrics.sessions.distinct_session_skill_used_count` are counts in the Claude API's Get Skill Usage response (`GET /v1/organizations/analytics/skills`, Claude Enterprise plan, `read:analytics` scope). They cover activity recorded while members had Chat and Cowork unified (Cowork's features inside claude.ai chat) turned on. The first is the same measure as the distinct conversation count in `chat_metrics`, and the second is the same measure as the distinct session count in `cowork_metrics`. Both are approximate in date-range mode, with typical error under 2%, and null where a distinct count cannot be computed.